# Self-test: web tools on self-hosted Claude Managed Agents

The web tools are `web_search`, which searches the web, and `web_fetch`, which reads pages. Both run through the server's inference provider. Answer each item before reading the solution.

**1. An operator adds only `web_tools.blocked_domains` to a server whose web tools were off, then applies the change. Are the tools still off?**
No. Adding `web_tools.blocked_domains`, `web_tools.allowed_domains` or `web_tools.max_content_tokens` sets the limit for every agent and also turns the tools on. From then on, session text can reach the search service and the fetched sites.

**2. A link appears in a custom tool result, and another appears only in an MCP tool result. Which can the agent fetch?**
Only the first. Custom tool results, user messages, search results and fetched pages are the accepted origins. A URL seen only in an MCP tool result, a file or a system prompt has to be sent in a user message.

**3. An agent saved last month lists a domain that a new server-wide limit doesn't allow. What comes next?**
Update the agent, and do so before starting sessions with it.

**4. Which feature makes an agent wait for approval before it searches or fetches?**
Permission policies in Claude Managed Agents.

**5. A company wants to run the self-hosted product. Whom does it contact?**
Its Anthropic account team. A developer whose Claude Console organization already has access signs in to the Claude Console and switches to that organization.